SOAR stands for Security Orchestration, Automation, and Response. As Anthropic's Zero Trust for AI agents guide describes them, today's SOAR platforms enable security teams to do three things: integrate and coordinate separate security tools, automate repetitive tasks, and streamline the workflows used for incident and threat response. The guide presents them as the current generation of security orchestration, ahead of a next generation that it calls Agentic SOAR.